Aisha joined a game studio and cloned the main repository onto her Windows PC. Claude Code ignored every team convention, and when she opened `CLAUDE.md` she found a single line where pages of instructions should have been. A colleague had committed `CLAUDE.md` as a symlink to `AGENTS.md`.

Git checks out a committed symlink as an ordinary text file unless `core.symlinks` is enabled, which leaves that clone with a one-line `CLAUDE.md`. Recreating the link on Windows isn't simple either, since it requires Administrator privileges or Developer Mode.

Whenever anyone who clones a repository works on Windows, Claude Code projects should use the import approach. The team replaces the symlink with a regular `CLAUDE.md` next to `AGENTS.md`:

```markdown
@AGENTS.md
```

That line pulls the shared instructions into Claude Code without depending on symlink support.